Holding the server API key won't get you into the browser console of a self-hosted Claude Managed Agents server, because people sign in there through their identity provider. The console lives at the address applications use for the API. If they call `https://cma.example.com`, point a browser at `https://cma.example.com/` and choose **Continue with SSO**.